**Self-hosted sandboxes: what stays with Anthropic**

Self-hosted sandboxes (Claude Managed Agents, beta) move tool execution to your infrastructure, but Claude itself keeps running on Anthropic's side. Tool inputs and outputs still flow to Managed Agents at Anthropic, because the model needs the results to determine its next step. Skills and memory stores are also stored by Anthropic. Your sandbox holds a copy of them for the session.